**Q: I count tokens before calling Claude, but how do I decide what my cutoff should be? I just picked a round number.**

Base the cutoff on two numbers that Anthropic's models overview page lists for each Claude model. The first is the context window, the most tokens the model can take in one request, including Claude's answer. Your limit has to stay below it, with room for that answer. The second is the price for each million input tokens, which tells you the most that one request's input can cost at your limit. For Claude Opus 5.5, the context window is 1 million tokens, and a 200,000-token limit keeps one request's input to no more than about a fifth of the per-million price.